**Q: Which parts of the workflow do the Microsoft Dataverse plugin's skills handle?**

Seven areas are named in the plugin's listing on the Claude plugin marketplace. The Microsoft Dataverse plugin comes with specialized agent skills that, the listing says, orchestrate every aspect of the Dataverse workflow. Three of the named areas concern the data itself: record creation and updates (CRUD), bulk data import, and advanced queries and analytics. Two concern structure and packaging: schema authoring and solution lifecycle management. The remaining two are operational: environment administration, and security and access controls.